# How to Run a Multi-Turn, Multi-Tool Conversation with the Claude API

Some user requests take more than one tool call to answer. With the Claude API, your application handles them by cycling through five steps. Tools are functions in your own code that Claude can ask you to execute, and result blocks are how you report what they returned.

1. **Send the request.** Pass the user's message to Claude together with the available tools.
2. **Read the reply.** Claude responds with text, tool requests, or both.
3. **Do the work.** Execute all of the requested tools and create a result block for each.
4. **Report back.** Send those results to Claude as a user message.
5. **Repeat.** Continue the cycle until Claude provides a final answer.

## Choosing the right function in step 3

When several tools are on offer, your code must connect each requested name to an implementation. In Python, a small router with `if`/`elif` branches does this, unpacking the tool's input as arguments:

```python
def run_tool(tool_name, tool_input):
    if tool_name == "get_current_datetime":
        return get_current_datetime(**tool_input)
    elif tool_name == "another_tool":
        return another_tool(**tool_input)
    # Add more tools as needed
```

With routing kept in one function, you can add tools while the core conversation logic behind the five steps stays as it is.

## Carrying the history forward

Keep adding to the same conversation history on every cycle. The history maintains the complete context, including the results of tools that ran in earlier turns. With that record available, Claude can build upon previous tool results and combine several tools over several turns into a full answer to a complex request.